**Q: I'm new to this, so sorry if it's basic. With the Claude Enterprise plan, is there a way to put a particular person in charge of our company's workspace?**

There is. The Claude Enterprise plan includes what Anthropic calls role-based access with fine-grained permissioning, and this feature lets an organization designate a primary owner for its workspace. Anthropic's September 10, 2024 announcement of the plan said that designating a primary owner enhances security and information management. Role-based access appeared there as one of the plan's security and administrative controls, next to single sign-on (SSO) and domain capture.